Wei's Model Context Protocol (MCP) server has begun refusing valid tool calls. The logs show an integer argument written as `42.0` in one place and `42` in the other, one in an HTTP header and one in the JSON body, and his validation code compares them as text.

MCP proposal SEP-2243, created 2026-02-04 for the Streamable HTTP transport, requires servers that process the body to reject header and body mismatches, but it adds guidance for this case. When validating integer parameter values, a server SHOULD compare the header value and the body value numerically rather than as strings. Under that approach `42.0` and `42` count as equal. Wei should parse both values as numbers before comparing them, and reject the request only when the numbers differ. As SEP-2243 is a Final historical record, he should confirm the wording in the current MCP specification.